`date` marks the UTC day that a Claude Code Usage Report record covers. The beta Claude API endpoint `GET /v1/organizations/usage_report/claude_code` returns it as an RFC 3339 timestamp at midnight UTC. This format differs from the request side, where the `starting_at` query parameter selects the single day with a plain YYYY-MM-DD date such as `2026-07-01`.

```json
"date": "2025-08-08T00:00:00Z"
```